"Building with Claude in Europe: Agent Fundamentals" is an Anthropic and Mesh-AI webinar, available on demand, whose practical content spans three areas. Hands-on demos convey the technical fundamentals of agent development. Practical approaches are offered for assessing agentic capabilities and for ensuring that agents meet performance benchmarks. Viewers are also shown how they can use Claude Agents in production.